`file.Filename` holds the name that the agent or the uploader gave to a file listed for a Claude Managed Agents session (beta). Since the client didn't choose it, C# code leaves it out of the local path and saves under `file.ID`. The property remains useful for output: printed beside the ID, it shows which saved file is which. In this example `outDir` is the target directory and `file` is an item from `client.Beta.Files.List`:

```csharp
await using var target = File.Create(Path.Combine(outDir.FullName, file.ID));
Console.WriteLine($"{file.ID} {file.Filename}");
```